**Python SDK: what goes in the first argument of `client.organization.workspaces.rate_limits.update`? I've been reading `group.id` off each entry.**

`group.id` is the wrong value. The first argument is the `rate_limit_id` in `POST /v1/organizations/workspaces/{workspace_id}/rate_limits/{rate_limit_id}`, the Set Workspace Rate Limits endpoint of Claude's Rate Limits API. Take it from the top-level `id` of the group's entry in the organization endpoint's response. The `id` nested inside `group`, which starts with `rlg_`, doesn't belong in that path. The workspace list endpoint returns the usable value too, in a field named `rate_limit_id`.

```python
client = anthropic.Anthropic()

entry = client.organization.workspaces.rate_limits.update(
    "rlt_01NwFawrTvAijwqn8AjKVBPS",
    workspace_id="wrkspc_01JwQvzr7rXLA5AGx3HKfFUJ",
    limits=[{"type": "requests_per_minute", "value": 1500}],
)
```

These IDs differ among organizations, so look them up in each organization you manage. The client needs Admin API credentials and reads the key from `ANTHROPIC_API_KEY`.